**I'd like a second opinion before Claude Code wraps up a turn, something that checks the work is really finished. Can I do that without writing a script?**

Yes, attach a prompt hook to the `Stop` event. A prompt hook sends the event's JSON input and your instructions to an LLM, which decides whether Claude may finish:

```json
{
  "hooks": {
    "Stop": [
      {
        "hooks": [
          {
            "type": "prompt",
            "prompt": "Evaluate if Claude should stop: $ARGUMENTS. Check if all tasks are complete."
          }
        ]
      }
    ]
  }
}
```

`$ARGUMENTS` is replaced by the hook input JSON. If the evaluating model returns `ok: false`, its reason is fed back to Claude and the turn continues. The exception is a response that also sets `impossible: true`, which lets the turn end.